**Model string for Haiku in the Claude Cookbook web page summarizer?**

It is `claude-haiku-5-5`. The Claude Cookbook recipe "Summarizing web page content with Claude Haiku" keeps that model ID in a Python constant during setup and later passes the constant as the `model` argument of its Claude API call, made with the Anthropic Python library:

```python
from anthropic import Anthropic

client = Anthropic()
MODEL_NAME = "claude-haiku-5-5"

messages = [{"role": "user", "content": "<content>...</content>Please produce a concise summary of the web page content."}]
response = client.messages.create(model=MODEL_NAME, max_tokens=2048, messages=messages)
```

In the real recipe, the fetched page content sits where the `...` appears above. Because the ID is written once, in `MODEL_NAME`, there is a single line to check when you want to confirm which model produces the summary.